**Q: I've read up on thinking in the Claude API generally. Can I assume extended thinking follows exactly the same rules?**

Don't assume so. Extended thinking on Claude Platform has a rule set of its own, covering five areas: budget rules, which models support it, interleaving behavior, turn structure, and caching behavior. General knowledge of thinking won't settle questions in those areas, so look each one up for extended thinking specifically. Model support is the sensible first check, since it tells you whether extended thinking is an option on the Claude model you plan to call. After that, review budgets, interleaving, turns and caching. The Extended thinking reference page gathers all five topics in one place.